**Microsoft Foundry (hosted on Azure) as a subset**

Microsoft Foundry (hosted on Azure) names 7 models for adaptive thinking through the Messages API: Claude Opus 5.5, Claude Opus 5, Claude Opus 4.8, Claude Sonnet 5.6, Claude Sonnet 5.5, Claude Sonnet 5, and Claude Haiku 5.5. Adaptive thinking means that Claude judges whether each request needs reasoning and how much. Every one of those 7 also sits among the 17 models listed for Microsoft Foundry (hosted on Anthropic), which makes the Azure list a subset of the larger one.